**I'm a bit puzzled. One of our Claude Tag credentials is a plain `bearer` type, which the API supports, yet it shows `read_only: true`. I thought only unsupported types got locked.**

An unsupported type is only one cause. In the Claude Tag API (beta, available to Claude Enterprise organizations only), a Bundle credential also becomes read-only when it carries a setting that the API doesn't have. Examples are a limit on HTTP methods, another port, or extra JWT claims. For comparison, a credential that you add through the API applies to HTTPS requests on port 443 with any method.

Open the credential in claude.ai and check for a setting like these. While it's read-only, API updates and deletes return `400` with `credential_read_only`, and edits happen in claude.ai.